Claude Duet for Mac is removed in three steps, taken in order. First, log out of each account in the app. Second, quit the app. Third, move it from Applications to the Trash. Removing the app does not remove conversations, because chats stay in the user's Claude account.